**Continuing long Skill work across repeated requests**

Code that runs lengthy Agent Skill tasks on the Claude Messages API should resend paused responses a limited number of times, for example 10. Every continuation adds the full `response.content` to the history, keeps the container ID and the Skills, and includes the code execution tool. An Anthropic Python SDK version, placed after the first call has set `response`:

```python
skills = [{"type": "anthropic", "skill_id": "xlsx", "version": "latest"}]
max_retries = 10

for _ in range(max_retries):
    if response.stop_reason != "pause_turn":
        break
    messages.append({"role": "assistant", "content": response.content})
    response = client.messages.create(
        model="claude-opus-5-6",
        max_tokens=4096,
        container={"id": response.container.id, "skills": skills},
        messages=messages,
        tools=[{"type": "code_execution_20250825", "name": "code_execution"}],
    )
```

The stop reason that keeps the loop going is `pause_turn`.